**Skill content that arrives with no action from the model**

In an agent that supports Agent Skills, a skill's instructions can reach the model even though the model took no step to activate that skill. This happens when the user names the skill directly, and the harness (the software that runs the agent) handles both the lookup and the injection. An autocomplete widget showing available skills while the user types can make the option discoverable. The mechanism is known as user-explicit activation, and it is typically triggered by a slash command or a mention.